**Tidying up after an experiment**

Ravi, a graduate student, has finished testing a notebook reviewer and wants his script to put away the session and the environment it created.

In Claude Managed Agents (beta), cleanup means archiving both resources, in order, with the Anthropic Python SDK. First he waits until the session is idle, then he archives the session, and finally he archives the environment that the session ran in. Anthropic's Claude Cookbook example does the waiting with `wait_for_idle_status`, a helper imported from its `utilities` module.

```python
from utilities import wait_for_idle_status

BETAS = ["managed-agents-2026-04-01"]

wait_for_idle_status(client, session.id)
client.beta.sessions.archive(session.id, betas=BETAS)
client.beta.environments.archive(env.id, betas=BETAS)
```

In Ravi's script, `client` is `anthropic.Anthropic()`, `session` came from `client.beta.sessions.create`, and `env` came from `client.beta.environments.create`. Both archive calls take the resource's ID and the same `betas` list.